The Thuztra plugin for Claude Code consists of a skill and nothing more; its marketplace listing describes it as "Skill only". Installing it teaches Claude Code how to use Thuztra, but the workflow it teaches depends on a separate piece of software, the Thuztra desktop app. That app is available for Mac, Windows or Linux.